**Where an ID like `sevt_abc123` belongs when answering a tool call**

When an agent in a Claude Managed Agents session requests a custom tool, the request appears as an `agent.custom_tool_use` event with its own ID, for instance `sevt_abc123`. Keep that ID, because the reply has to point back to it. A Go client using the beta SDK puts it in the `CustomToolUseID` field of `BetaManagedAgentsUserCustomToolResultEventParams`. Calls whose `evaluated_permission` is `deny` are not run and receive no reply, while calls marked `ask` are confirmed before the tool executes.

```go
params := &anthropic.BetaManagedAgentsUserCustomToolResultEventParams{
    CustomToolUseID: toolUseEventID, // e.g. "sevt_abc123"
    Content:         content,        // the tool's output blocks
}
```